A platform engineer at a logistics company wants contract renewals and court dockets watched on a schedule, driven by the company's own workflow system with nobody sitting at a chat window. Claude for Legal (anthropics/claude-for-legal) has five scheduled agents that can be deployed as Claude Managed Agents behind one's own orchestrator: the regulatory feed monitor, renewal watcher, docket watcher, diligence grid and launch radar.

She exports her API key and runs the deploy script once for each agent, passing its slug:

```bash
export ANTHROPIC_API_KEY=sk-ant-...
scripts/deploy-managed-agent.sh reg-monitor
scripts/deploy-managed-agent.sh renewal-watcher
scripts/deploy-managed-agent.sh docket-watcher
scripts/deploy-managed-agent.sh diligence-grid
scripts/deploy-managed-agent.sh launch-radar
```

For her two needs, the `renewal-watcher` and `docket-watcher` lines are the ones to run.